For a remote chess club, Tomasz is writing a Linux bot that should pick up each player's camera as they enter the session, including when several arrive together. The Zoom plugin's Video SDK for Linux architecture guide (partner-built, in anthropics/knowledge-work-plugins) handles this in the `onUserJoin` callback of its bot example. The callback receives an `IVideoSDKVector<IZoomVideoSDKUser*>`, a list of the users who joined, so the code walks it with `GetCount()` and `GetItem(i)`. For each user it gets the video pipe, the object that receives another user's stream, and subscribes at 720p.

```cpp
void onUserJoin(IZoomVideoSDKUserHelper*, IVideoSDKVector<IZoomVideoSDKUser*>* users) override {
    for (int i = 0; i < users->GetCount(); i++) {
        IZoomVideoSDKUser* user = users->GetItem(i);
        IZoomVideoSDKRawDataPipe* pipe = user->GetVideoPipe();
        pipe->subscribe(ZoomVideoSDKResolution_720P, videoDelegate);
    }
}
```

The `videoDelegate` argument is the object that receives the frames.